# Code Review: A Memory Cleanup Script for Claude on Google Cloud (Anthropic Managed)

The pull request adds a shell step that deletes one memory from a memory store through the beta Delete a Memory endpoint, then logs the `id` field of the JSON response.

```bash
curl https://claude.googleapis.com/v1/projects/$ANTHROPIC_GOOGLE_CLOUD_PROJECT/locations/global/workspaces/$ANTHROPIC_GOOGLE_CLOUD_WORKSPACE_ID/invoke/v1/memory_stores/$MEMORY_STORE_ID/memories/$MEMORY_ID \
    -X DELETE \
    -H 'anthropic-version: 2026-10-21' \
    -H 'anthropic-beta: agent-memory-2026-07-22' \
    -H "Authorization: Bearer $(gcloud auth application-default print-access-token)" \
  | jq -r '.id'
```

**The request: approved.** The URL has the right shape for Google Cloud (Anthropic managed), running through project, `locations/global`, workspace and `invoke` before the memory path. Taking the bearer token from `gcloud auth application-default print-access-token` is also correct for this platform.

**The logged field: please change.** A successful call returns HTTP 200 with a `BetaManagedAgentsDeletedMemory` object, the confirmation of the deletion. It has three fields: `type`, whose value is `"memory_deleted"`, `memory_id`, and `id`. The script reads `id`, which is deprecated. `memory_id` replaces it and holds the same `mem_...` value, so the log output stays the same after this edit:

```bash
  | jq -r '.memory_id'
```

**The missing condition: please confirm.** The URL has no `expected_content_sha256` query parameter, the optional parameter that makes a delete depend on the memory's content hash. Leaving it out means the delete is unconditional, and the memory is removed regardless of what it holds when the request arrives. That is fine if the script should always remove this memory. If it should spare a memory whose content is no longer what the caller expects, add the parameter before merging.